**Does testing AI against my old work only apply to attendance-style reports, or could I use it for budgets?**

Budgets qualify. Claude Academy's Claude 101 course demonstrates the method with program attendance and employment data, but it works for any analytical task you're thinking of delegating. Donor analysis, budget forecasting, survey synthesis and outcome tracking are all named examples. The pattern is the same in each case: test first by having the AI reproduce an analysis you've already completed, and validate what works. Then you either apply the approach with more confidence or learn that the task is one you shouldn't delegate at all.